On a planning board for a bike-share dispatch assistant, someone has marked "credential security" as done. The reasoning is that the service now reaches the Claude API with tokens that expire quickly, so the cleanup of loosely managed identity-provider settings can be dropped.

The ticket should stay open. Workload Identity Federation exchanges a JWT signed by your identity provider (IdP) for a short-lived Anthropic access token. The short lifetime limits how much harm a leaked token can do, but federation alone is not a complete security solution. Its strength is capped by the upstream IdP, since that provider signs the JWT Anthropic verifies.

For defense in depth, combine federation with controls the IdP already offers: workload identity binding, conditional access, and audit logging. The team's IdP cleanup is the place to turn those on.